**Method-specific configuration keys for Claude Models on Google Cloud (Anthropic managed)**

`inferenceVertexOAuthClientId`, `inferenceVertexOAuthClientSecret`, `inferenceVertexCredentialsFile` and `inferenceCredentialHelper` are Claude Desktop on 3P keys that each belong to one authentication method for Claude Models on Google Cloud (Anthropic managed), the Claude API operated by Anthropic and billed through Google Cloud.

| Key | Method | Value |
| - | - | - |
| `inferenceVertexOAuthClientId` | In-app Google sign-in | OAuth client's ID |
| `inferenceVertexOAuthClientSecret` | In-app Google sign-in | OAuth client's secret |
| `inferenceVertexCredentialsFile` | Credentials file | File's absolute path |
| `inferenceCredentialHelper` | Helper script | Script's absolute path |